**Q: I came across something called Sybill while browsing plugins for Claude. What is it for?**

Sybill is a plugin listed in the Claude marketplace on claude.com, and it is aimed at sales work. Its tagline is "Ask AI about your sales calls, deals & pipeline," so the purpose is to let you put questions about those three things to Claude after you connect the plugin. Sybill's listing describes the product in its own words as "the context layer for your revenue org," where "org" is short for organization. The listing page has an "Add to Claude" link for connecting it.